**I assumed the Admin API would reject a Claude Desktop group policy for a group that doesn't exist. My write succeeded anyway. Is that a bug?**

That is the intended behavior. In the Claude Desktop configuration document at `/v1/organizations/desktop_config`, a `group_id` that matches no group is accepted, and the policy applies to nobody until a group with that ID exists. A mistyped ID therefore won't raise an error, so check the IDs yourself. As for the structure, `group_settings` is an object with an `entries` list. Each entry is one per-group permission policy, made up of a `group_id` and that group's `config`. The order of the list matters: entries are in rank order, with the highest-ranked policy first.